The start rate limit of a systemd unit is five starts in 10 seconds by default. If the unit that runs a Claude Code self-hosted runner reaches it, systemd stops restarting the unit. Start it again once the rate limit's interval has passed, or after you run this command:

```bash
systemctl reset-failed
```

The runner is the process that executes Claude Code cloud sessions in a self-hosted environment, a feature in public beta on Team and Enterprise plans.